Account identifiers, in the context of Claude in Microsoft Foundry, are values that identify the caller's Azure account and that Microsoft passes to Anthropic. Anthropic receives them on every call to Claude made through Foundry, under either hosting option (Hosted on Azure or Hosted on Anthropic). They include the tenant, the subscription, and the Foundry resource that the call went to.